Daniel leads engineering at a company that has been around for six years. It still has nobody dedicated to infrastructure or security, its cloud spending comes out of limited cash, and the next release must ship before an investor round closes. He is unsure whether a tool aimed at startups is meant for him.

The AWS Startups Solution Architecture plugin, listed in the Claude marketplace, defines "startup" by technical constraints. Its listing gives three: "no dedicated platform or security team, a cost ceiling that is someone's runway, and a deadline that is a funding milestone." Runway here refers to the money that keeps the company operating. Daniel's situation matches all three conditions, so by the plugin's own definition his constraints are startup constraints and the plugin's guidance is aimed at teams in his position.